Whenever a permission error comes back from the remote server, Wei's code editor plugin deletes its stored token and tells the user to start over. He wants a proper recovery routine and needs to know the order of operations.

The plugin is a Model Context Protocol (MCP) client using HTTP, so the step-up authorization flow in the MCP authorization specification (version 2026-07-28) applies. Step-up obtains a new access token with more scopes (permissions) in four steps:

1. Parse the error information from the authorization server response or the `WWW-Authenticate` header.
2. Determine the required scopes as the union of the previously requested scopes and those in the current challenge.
3. Initiate (re-)authorization with that scope set.
4. Retry the original request with the new authorization, no more than a few times.

If the request still fails after those retries, Wei's plugin treats it as a permanent authorization failure.